A spreadsheet-analysis product lets Claude run code on uploaded files. After moving its reporting to newer endpoints, the developer sees a usage row with no model name, and a lookup keyed on model breaks.

That row is expected. The legacy Usage and Cost API left code execution out of its usage report, whereas the Usage and Cost Analytics API (in beta) shows it as usage rows with `model: null`. The Analytics API also adds request counts, which the legacy API lacked: `requests` appears on both the usage and cost endpoints, and usage rows gain `total_tokens`. This Python SDK example tolerates the null model:

```python
client = anthropic.Anthropic()

rows = client.beta.organization.analytics.usage.list(
    starting_at="2026-09-01T00:00:00Z",
    ending_at="2026-09-08T00:00:00Z",
    group_by=["model"],
)

for row in rows:
    label = row.group.model or "no model"
    print(label, row.usage.requests, row.usage.total_tokens)
```